**Why an untargeted destroy leaves your EFS bucket intact**

Four kinds of resource are protected from destruction in the Terraform file that sets up an Amazon S3 bucket as customer-owned storage for Enterprise Frontier Safeguards (EFS), a beta on Claude Platform: the bucket, its settings, its bucket policy and the key. As a result, a `terraform destroy` issued with no `-target` ends in failure, and every resource survives, so Anthropic's IAM roles also remain in place. The setting those four carry is `prevent_destroy`.